Claude's health features on Android let Claude read and analyze health and fitness data, and they come with several conditions. They are in beta on Pro, Max and Ultra plans only. They require Android 14 or later and Health Connect, Android's centralized platform for health and fitness data. They are also currently limited to users in the US.